How large will the next request be? In the Claude Python SDK, `response.usage.input_tokens + response.usage.output_tokens` gives a usable measure, since the assistant's reply goes back out with the following turn. A program checks that total against a constant such as `COMPACT_AT_TOKENS`, chosen close to its actual input budget. Passing the threshold is not sufficient alone, because `pending is None` must also be true, showing that no summary request is still outstanding. Both conditions belong to the check that starts background compaction, a beta feature.